On Amazon Bedrock (`bedrock-runtime`), compaction on demand is a beta for supported Claude models, called through InvokeModel and not through Converse. A request sends the `compact-2026-09-04` beta and asks for a summary, and the response holds a single `compaction` content block. Each later request that includes this block has to send `compact-2026-09-04` again in the same way.